An engineering manager was surprised to see Claude's note-taker appear in the weekly planning call, since nobody remembered sending it in. Hiro, the team's administrator, wants to learn whether a person launched it or it came from someone's calendar.

The `start_path` field settles this. In the Compliance API activity feed (`GET /v1/compliance/activities`), the `meeting_assistant_started` activity records that the Claude Meetings assistant was started for a meeting on a member's behalf, and `start_path` says how it was asked to join. The value `session` means it was sent from the member's own app, `scheduled` means it joined from the member's calendar, and `unspecified` is the third possible value. An excerpt:

```json
{
  "type": "meeting_assistant_started",
  "start_path": "scheduled"
}
```

A record like this one tells Hiro that the assistant joined from a member's calendar.